**Members with usage** is a tile on the **Breakdown** tab (beta) of **Analytics** in the Claude government organization admin portal. It counts members who had any usage, up to 10,000 members. The definition is broad: a member who did nothing more than open Claude Desktop is included in the count.